**`BetaFallbackMessageIterationUsage` as a signal**

A `BetaFallbackMessageIterationUsage` entry works as an indicator in the Claude beta Messages API. Its presence in `usage.iterations`, the per-iteration token usage array, signals that a fallback model served the response to a server-side fallback request. Server-side fallback is the opt-in mechanism that retries a request on one or more substitute models when the requested model declines for policy reasons.